Microsoft sign-in, which connects the Claude for Microsoft 365 add-in with the work account signed in to Office, sets two conditions for a gateway. The issuer must be `https://login.microsoftonline.com/<tenant ID>/v2.0`. A gateway that takes an access token also needs a scope for its own API. That scope names the API either by a URI, such as `api://example.com/.default`, or by the client ID of the Entra app on the Connection page, such as `<client ID>/.default`.